Digital Risk Protection is one of the defenses in Doppel, the Claude-powered social engineering defense platform on Claude Marketplace. Doppel's listing credits it with three capabilities. Customers can see attacks while they are still forming, map the attacker's infrastructure across channels, and then dismantle that infrastructure at the source. It shares a common Superintelligence Layer with Doppel's Email Security and Human Risk Management.